**`inputSchema` in v2 of the MCP TypeScript SDK**

A tool's `inputSchema` in v2 of the MCP TypeScript SDK is a Zod object schema. It is written as `z.object({...})`, or as `z.strictObject({...})` to reject unknown arguments. The SDK does three things with that one schema: it derives the JSON Schema that clients see, validates arguments before the handler runs, and infers the handler's argument types so that no annotation is needed.

```typescript
server.registerTool(
  "example_greet",
  {
    title: "Greet",
    description: "Greet someone by name",
    inputSchema: z.object({ name: z.string().describe("Who to greet") }),
    annotations: { readOnlyHint: true }
  },
  async ({ name }) => ({ content: [{ type: "text", text: `Hello, ${name}!` }] })
);
```